Priya maintains a front-end codebase and wants to write a Claude Code plugin that works on one task over repeated rounds. She needs somewhere to record which round it is on, when to stop and what the task is, and she wants an existing plugin to learn from.

The plugin-settings skill, part of the plugin-dev toolkit in anthropics/claude-plugins-official, cites the ralph-loop plugin as a real-world example. Its loop state is kept in `.claude/ralph-loop.local.md`:

```markdown
---
iteration: 1
max_iterations: 10
completion_promise: "All tests passing and build successful"
---

Fix all the linting errors in the project.
Make sure tests pass after each fix.
```

The YAML frontmatter, meaning the block between the `---` lines, carries three structured fields: `iteration`, `max_iterations` and `completion_promise`. The task prompt goes in the markdown body underneath. One file therefore holds both the loop's values and its instructions.